A museum audio-guide backend logs which of its Java functions Claude requests, and the developer's filter for `GetWeather` matches nothing on the outdoor sculpture tour. The log shows `get_weather` instead.

This is how the Anthropic Java SDK names a tool, a function offered to Claude through `addTool()` on the beta `MessageCreateParams` builder. It takes the simple name of the tool class and converts camel case to snake case, with every letter in lowercase, so `GetWeather` turns into `get_weather`. Claude's tool calls carry the converted name, and `toolUseBlock.name()` on the `BetaToolUseBlock` returns it. Comparisons should therefore use the snake-case form:

```java
if ("get_weather".equals(toolUseBlock.name())) {
    GetWeather tool = toolUseBlock.input(GetWeather.class);
}
```

A class annotated with `@JsonTypeName` is the exception, because the SDK then uses the annotation's value as written.